**Q: We're moving our plugin repo to a new Git host. I figure I just edit the URL in Claude Desktop on 3P's config and users won't notice. Right?**

They would notice. Changing the `url`, `repo` or `path` of an `allowedPluginMarketplaces` entry counts as removing the marketplace, which uninstalls the plugins that users installed from it. Changing `ref` does not have that effect.

To avoid the uninstall, set `expectedName` on the new entry to the old marketplace's manifest name, in the same change that removes the old entry. Match the letter case, and leave the field set afterward.

```json
{
  "source": "git",
  "url": "https://newhost.example.com/acme/plugins.git",
  "expectedName": "acme-plugins"
}
```

Plugins that the new marketplace holds under the same names then normally stay installed, though some exceptions exist.